`async_tools.supported` set to `false` in the Claude Models API tells a client which request contents will fail on that model. Async tools are the feature for answering a slow tool call at once and sending its result later. On a model without them, the Claude API returns a 400 error if the request includes either of these:

- the `wait_20261101` tool
- a `tool_result` block with `status: "running"`